Claude for Financial Advisors, Anthropic's suite of connectors and workflow skills for advisors, added new connectors to a set that already existed in Claude. The connectors available beforehand included Microsoft 365, Salesforce, DocuSign, Box, S&P Global and Morningstar. Anthropic's list of those earlier connectors was not exhaustive, and the new ones, such as Wealthbox, Vanguard and Zocks, joined them.